Before approving a purchase for forty colleagues, the operations lead at a food bank wants a list of what each seat comes with and how accounts and invoices are handled. The Claude for Nonprofits Team plan includes both Claude and Claude Code, Anthropic's coding tool. Claude for Nonprofits skills arrive pre-installed, and nonprofit plugins are part of the plan too. Staff get access to file creation, which covers docs, slides, spreadsheets and PDFs. On the administrative side, the plan provides single sign-on (SSO) and domain capture, along with central billing and administration. Nonprofit guides and docs are also included. The Team plan is for organizations purchasing 2 to 150 seats, so a staff of forty falls within its range.